Persistent compute, memory and storage were the three things Rakuten bet early that agents would need in order to go past chat-based AI interaction. Because nobody had yet done this work, the company's engineers put significant effort into creating the infrastructure themselves, a decision later described as correct for its time. That account came from Yusuke Kaji, Rakuten's General Manager of AI for Business, in his Q&A with Anthropic on adopting Claude Managed Agents.